A control that an administrator sees in Security Center, the claude.ai page opened from the Security posture sidebar item, may be absent from the current results your tool fetched. An attestation found on that page or in the Activity Feed may be absent as well. Differences of this kind have a known cause: the Compliance API's Security posture endpoint omits some controls and some attestations from its response.